**Q: I'm not technical at all. My company says we're getting Claude on our phones through Microsoft Intune. What am I supposed to look for, and how do I log in?**

Wait until your IT team has finished setting up Claude for Intune, then download the app on your iPhone or iPad. The listing name differs slightly from the product name: look for "Claude Intune." You can get it from the App Store or from your Company Portal. To log in, sign in with Microsoft and your company's SSO, meaning single sign-on. These are the steps Anthropic gave when it announced the app in the Claude changelog on October 5, 2026.